**Fast mode on Claude Opus 5.5: what changed on October 15, 2026**

Fast mode for Claude Opus 5.5 came out of research preview on October 15, 2026. Developers no longer had to request access, and the model received a default fast mode rate limit in three usage tiers: Start, Build, and Scale. The same day brought the feature to Claude in Microsoft Foundry, for deployments hosted on Azure. Claude Opus 5 and Claude Opus 4.8 were not part of the change, and their fast mode stayed in research preview.